**Q: My MCP server runs on my laptop over STDIO. How do I point the Claude Messages API at it?**

You can't connect it directly. The beta MCP connector, which links the Messages API to Model Context Protocol (MCP) servers without a separate client, does not accept local STDIO servers. It requires a server that is publicly exposed through HTTP. Two transports are supported: Streamable HTTP and SSE, and either one works. The address goes in the `url` field of the server's `mcp_servers` entry and must start with `https://`, for example `https://example-server.modelcontextprotocol.io/sse`. The entry's `type` is `url`, currently the only supported value.